The Office Telemetry Log is a log on Windows client devices that can list events about Office add-ins, which helps when investigating performance problems with Claude for M365. Two of its add-in events are "Add-in used too much CPU" and "Add-in encountered runtime error". The log records events only after the `EnableLogging` policy is turned on, since Office leaves data collection disabled by default.